**We're torn between Amazon Bedrock and Google Cloud Vertex AI for Claude. I assume the two clouds are missing the same extras?**

They overlap on two gaps and differ on two others. Neither Amazon Bedrock nor Vertex AI supports server-side `fallbacks`, and neither has cache diagnostics. Bedrock additionally lacks fast mode and task budgets, so all four features are unavailable there.

Vertex AI does better on that second pair. Task budgets are in beta on it, behind the header `task-budgets-2026-03-13`. Fast mode exists on Vertex AI too, but only for a few models: Claude Fable 5.2 and Claude Mythos 5.2, plus Claude Opus 5.6 if Anthropic's Fast Mode docs page lists it there. If your design needs server-side `fallbacks` or cache diagnostics, the first-party Claude API is the only platform where they are confirmed.